**Repeated attempts to reach a proxy-blocked MCP server**

Someone running Claude Code behind a network proxy may have configured an MCP (Model Context Protocol) server that the proxy refuses to let through. Before version 2.1.290, startup tried such a server three more times. The October 5, 2026 release, Claude Code 2.1.290, dropped those retries for the case where the proxy answers with HTTP 403. The installed version can be checked with `claude --version`.